**Claude Opus 4.8 in Claude Code 2.1.154**

Claude Opus 4.8 arrived in Claude Code, Anthropic's agentic coding tool, with version 2.1.154. It defaulted to high effort, and a higher level was available for the hardest tasks:

```
/effort xhigh
```

Two related changes shipped in that version. The `/claude-api` skill gained Opus 4.8 support along with guidance for migrating from 4.7 to 4.8. The `/effort` slider labels were also renamed for clarity, from "Speed"/"Intelligence" to "Faster"/"Smarter".